`changeZoomRoomsAppVersion` identifies the Zoom Rooms API operation that changes the Zoom Rooms app version. It is a `PUT` request to the `app_version` path beneath a specific device in a specific room:

```
PUT https://api.zoom.us/v2/rooms/{roomId}/devices/{deviceId}/app_version
```

The Zoom plugin's rest-api reference `rooms.md`, in anthropics/knowledge-work-plugins, files it under the Zoom Rooms Devices tag next to `deleteDevice`.